**Coordinating several Claude Code instances**

Several Claude Code instances can work together with shared task lists and direct messaging between agents, under one session that leads and coordinates the independent teammates. This arrangement is called agent teams. A developer using the Claude Agent SDK cannot set it up directly through SDK options, because it is a feature of the Claude Code CLI. For delegating a single isolated subtask from an SDK agent, subagents are the matching feature.